Before adding a diagramming plugin to Claude, an IT administrator at a design studio wants an inventory of what comes inside it, so he can tell staff what it covers.

The Claude marketplace listing for the Lucid plugin names six included skills, each aimed at one kind of work in Lucidchart or Lucidspark:

- `creating-lucid-skills`, for writing or improving reusable workflow skills
- `find-and-use-lucid-templates`, a guide to using template documents when creating new documents
- `lucid`, for tasks such as searching, editing, exporting, sharing and commenting
- `lucid-audit-artifacts`, for audit or compliance diagrams
- `lucid-create-flowchart`, for flowcharts and process maps
- `lucid-diagram-bpmn`, for BPMN 2.0 diagrams

He can copy those six names and purposes into his note to staff.